**Q: Terraform, Claude Tag Slack workspaces data source: what's inside `slack_channel` under `sources`?**

One field, a read-only string named `slack_channel_id`. It holds the channel's identifier, which starts with `slch_`. In the Anthropic Terraform provider's `anthropic_beta_claude_tag_slack_workspaces` data source, `sources` records which settings level each value in `settings` comes from, and `slack_channel` is the level for a channel. The shape is identical under `items.sources.guest_policy` and under the elements of the `items.sources.instructions` list. For the guest policy, the full path is `items.sources.guest_policy.slack_channel.slack_channel_id`. This `slch_` value differs from Slack's own channel identifier, which starts with `C` or `G`.